# Review of a Draft AI Rollout Plan

A department lead drafted a three-line plan. The comments below check it against Claude Academy's AI fluency ecosystem, which has three levers: mindsets (what people believe about AI), skills (their ability to complete complex tasks with AI) and access (what they can use).

**Draft line 1: "Open by listing what staff don't yet know about AI."**
Reverse this. Rollouts that dwell on missing knowledge make people cautious, while those that take existing strengths and apply them to new tools get people experimenting and exploring. When Anthropic asked about people's hopes for AI, professional excellence ranked first.

**Draft line 2: "Score each team on the three levers and finish when all are rated good."**
Remove the scoring. The ecosystem isn't a rubric, and it offers neither a "good rating" nor an end point. Use it to shape strategy.

**Draft line 3: "Improve the prompt for our hardest task, then stop."**
Prompt work is one step. In Claude Academy's example of a demanding task tracked across fifty attempts, refined prompt language and a skill added for reliable output formatting produced the first rise in success. A further rise came from a rubric that let the AI check its own work, plus adversarial checks for extra validation.

**Suggested addition.** Begin with one team and pick one conversation:

- For mindsets, present them at a team meeting and talk through which matter most to the work.
- For skills, have people describe the hardest task they can complete with AI, and their method.
- For access, find out which information the AI tools can reach.